**How a link-mode `command` plugin gets its version**

In Claude Code, a `command` plugin source with `"mode": "link"` loads the directory its shell command prints in place. The plugin's version is derived from two things: the printed directory's real path and its top-level entries. The files inside those entries play no part. To signal that the plugin has new content, have the command print a different path. Link mode is unavailable on Windows.

```json
"source": {
  "source": "command",
  "command": "my-tool claude-plugin-path",
  "mode": "link"
}
```